**Charts, details, metrics and Spotify playlists for tracks**

Track-level music data in Claude is organized under four tool names in one marketplace plugin. The chart tool is `get_track_chart`, the details tool is `get_track_details`, the metrics tool is `get_track_metrics`, and the tool named for Spotify playlists is `get_track_spotify_playlists`. Together they make up the track tools of Viberate music data, a music industry plugin found in the Claude marketplace on claude.com.